Funders change their deadlines and priorities, so a date in a research summary is not something to plan around until it has been seen on the funder's own website. The same site is the test for Claude's description of each funder: open the cited link, compare, and drop the funder from the list if the two disagree. For unconfirmed details that the site doesn't answer, the funder is the one to ask. These checks apply to any list produced in Claude Cowork by /funder-and-grant-research, part of Claude for Nonprofits.